An investment banking associate gives Claude the exact slide titles his managing director dictated, lists six companies and three years, and asks for a chart on one slide and a table on another. He worries the finished deck will drift from those instructions.

The competitive-analysis skill, in the Market Researcher plugin of Anthropic's financial-services repository, has a group of checks called prompt fidelity, meaning faithfulness to the user's request. Before finishing, Claude is told to confirm four things: slide titles match what the user specified, verbatim; charts appear where the user said chart and tables where they said table; every competitor, year and data point the user listed is present; and exact values and formats are as specified. For this associate, a reworded title or a missing sixth company would fail the check.